`anthropic[aiohttp]` is the pip extra (an optional add-on named in brackets) that adds the `aiohttp` HTTP backend to the Anthropic Python SDK. The SDK's default backend is `httpx2`. Using `aiohttp` in its place is an option for asynchronous code, where it offers improved performance and better concurrency on requests to the Claude API.

```bash
pip install "anthropic[aiohttp]"
```